An operations engineer told Claude Code to check a deployment at regular intervals, then moved on to other work and left the session open. Hours later, his plan usage is much higher than his own typing explains.

A session-scoped scheduled task fires on its interval while the session is idle, and Claude reads the full context each time. His recurring check is attached to a session that already holds a long debugging conversation, so every firing draws usage for all of that history, however small the check itself is.

The cost follows from two things: how often the task fires and how large the context is. Before leaving a long session open, he should consider whether a scheduled task is still set to fire in it. Running `/context` shows what is consuming space in the context.